Dictation in a Claude chat starts with a click on the microphone button. What the user says is then turned into text in the message box, and pressing Enter sends that text to Claude. A user who can't find the microphone button can ask Claude how to turn on dictation.